**Q: I plan to merge the `prompt-audit` changes without benchmarking, since a cleanup can only remove tokens. Any objection?**

Yes, because it can add tokens too. The `prompt-audit` subcommand of the `claude-api` skill reviews instructions, skills and tool descriptions written for older Claude models, and a tool that was under-described can come out with a longer description than it went in with. Every uncached input token adds to time to first token on each call that sends it, so you can't assume the direction of the latency effect. Time the diff as you would any other change and let your eval decide whether it stays. The edits touch `system` or `tools`, so roll them out between conversations.